`claude_code_self_hosted_environments_enabled` is a settings update type that the Claude Compliance API returns from `GET /v1/compliance/activities`, in the `updates` array of a `ClaudeOrganizationSettingsUpdated` activity. It records a change to the organization's Claude Code self-hosted environments setting. The `previous_value` field holds the value immediately before the change. When that field is null or absent, the organization had not set the setting, so the default, which is off, applied.